The orchestrator strategy on Claude Platform has one model delegate parts of a job to subagents. With subagents on the next model down, Anthropic measured a cost about a third lower than the orchestrator's model alone at its default effort, on work larger than one context window. That work showed no measurable quality loss. Up to 25 subagents run at a time. For routine work, measure before adopting it.